Three attempts can stand behind a single `client.messages.create()` call to the Claude API: the original and up to two more. The Anthropic TypeScript SDK tries again after a connection error or a timeout, and after a response of 408 Request Timeout, 409 Conflict, 429 Too Many Requests or any 5xx server error. If you wrap calls in a retry loop of your own, its attempts come on top of these. This behavior is the SDK's built-in retry handling, which is active by default.